**Q: Surely MCP tunnels are just behind a beta header on Claude Models on Google Cloud (Anthropic managed)? Which one do I send?**

There's no header to send, because MCP tunnels aren't in beta on this platform. Their status is a plain No: not supported. That is firmer than the other labels you'll see for this Anthropic-operated platform. Self-hosted sandboxes, for example, are beta, and Managed Agents webhooks are unconfirmed, meaning not verified either way and worth testing.

The platform generally takes its feature availability from the first-party Claude API, and MCP tunnels are one of the listed exceptions to that rule. An application that depends on them can't use them on Claude Models on Google Cloud (Anthropic managed) and needs a different approach.